**The "audit many files for the same issue" workflow pattern**

"Audit many files for the same issue" is a common shape for a Claude Code dynamic workflow, which is a script Claude writes to orchestrate many subagents. The pattern fans out one agent per file. Afterward, the workflow collects the findings and verifies them. A prompt in this shape names the files, the issue to look for, and the verification step:

```text
use a workflow to audit every route handler under src/routes/ for missing authentication checks, and adversarially verify each finding before reporting it
```